Holding `write:claude_tag` on an Enterprise Admin API key means being able to update or delete Claude Tag Bundle credentials that people added outside the API, such as in claude.ai. Read-only credentials are the exception. The scope belongs to the Claude Tag API, which is in beta and available to Claude Enterprise organizations only. Because any key with it can change those credentials, limit who holds such a key.